At a manufacturer's head office, all outbound traffic passes through a gateway that demands a login. A network engineer testing Claude's web lookups keeps waiting for a credentials box that never appears.

It won't appear. Claude Desktop on 3P, the desktop app running on a third-party inference provider, can't prompt for a proxy username and password. When a proxy requires sign-in, such as with NTLM, web search calls for extra testing before rollout.

She has two routes to consider. She may need a local forwarding proxy on each device, which signs in to the company's proxy. Alternatively, the company can host its own remote MCP search server. Whichever she picks, she tests web search on each operating system and each network users work from, such as the office and home.